**Permissions in Slack's Claude-powered AI features**

Slack's AI features powered by Claude respected content and channel permissions, according to Anthropic's customer case study on Slack, a Salesforce company. The study gives enterprise security as the purpose. It lists this among the results of the collaboration between Slack and Anthropic, alongside time saved through summaries and recaps and search results that locate relevant content.